A product designer wants the consent dialog in her team's marketing agent to say which service is asking and for which tool. The developer finds the service name easily, but his search for the tool's name sometimes comes back empty.

Two fields on the `agent.mcp_elicitation` event in Claude Managed Agents on Amazon Bedrock (beta API) cover this. The event signals that an MCP server needs a person to act. `mcp_server_name` names that server and matches an entry of `mcp_servers` on the agent whose thread made the call. `mcp_tool_use_id` is the id of the waiting call's `agent.mcp_tool_use` event, which has the tool's name.

The empty searches come from child threads. If a child made the call, its `agent.mcp_tool_use` event may be in the child's stream and not in the primary one. On the primary stream's copy of the elicitation, `session_thread_id` names the thread to look in.